**A `helm upgrade` left your workers' key unchanged**

An operator upgrades the server chart of self-hosted Claude Managed Agents, expecting every environment key near expiry to be refreshed, and finds that the key they created for their own workers is the same as before. That is how the Helm charts behave: they renew their own key and no other. A self-created key is replaced by minting a new one, moving the workers, and revoking the old one. The `mint-key`, `list-keys` and `revoke-key` subcommands do this, and they belong to `cma-server-admin`, the admin CLI at the top of the release archive.